Mei runs a script that summarizes customer reviews for a furniture shop. Her log shows two kinds of trouble from last night: some requests failed outright, and others were cut off because her script gave up waiting after a short timeout. She wants to know which of these cost money.

Claude API billing through a Claude Console account charges only for successful API calls and completed tasks. The requests that failed aren't charged. The cut-off requests are different: when a client disconnects or times out in the middle of a request that was on track to succeed, that request is still charged. Mei therefore pays for each call that her script abandoned while it was heading toward success, even though she never received the summary. Her own client's timeout does not turn such a call into a free failed request.